Before a retail AI pilot launches, stakeholders should understand and accept concrete measures of success. Daily active users, feature utilization and session frequency show adoption, while time savings and inquiries handled per hour show efficiency. Conversion, cart abandonment and repeat purchases reflect customer impact. Sales lift, reduced markdowns, average order value and customer lifetime value capture revenue and margin. Net Promoter Scores (NPS), task difficulty ratings and willingness to recommend tools to colleagues gauge satisfaction. Together with quality, these make up the six dimensions that Anthropic's Enterprise AI Transformation Guide for Retail describes as typical.